**Some folders open, others don't**

Lindiwe, an accountant, can open her invoices folder in the Claude app on her laptop but not the folder with last year's budgets. Her administrator wants to check whether the organization moved from allowing everything to allowing a fixed set.

Under "Allow workspace folders", Claude Desktop offers two choices: "Allow all folders" and "Allow only the folders on the list". A switch between them appears in the Compliance API activity feed (`GET /v1/compliance/activities`) as update type `claude_desktop_workspace_folders_limited` (`ClaudeDesktopWorkspaceFoldersLimited`), inside a `ClaudeOrganizationSettingsUpdated` activity's `updates` array.

A `current_value` of true means "Allow only the folders on the list" is chosen. False or null means "Allow all folders". Neither choice applies while "Allow workspace folders" itself is off, so the administrator should also check `claude_desktop_workspace_folders_disabled` updates, where true means that the parent setting is off.